Implementers who need to know how a part of the Model Context Protocol (MCP) specification gets retired, and what SDKs owe their users when that happens, find the rules in one policy. A Specification Enhancement Proposal (SEP) numbered SEP-2596 adopted those rules, and amending them takes a Process SEP. This set of rules is the MCP Feature Lifecycle and Deprecation policy.